**Question:** I assumed our inference key is only exposed on the remote server while Claude Desktop is open. Is that how SSH sessions work on 3P?

**Answer:** No. Where Claude Desktop on third-party (3P) passes a credential, an SSH remote session runs Claude Code on the host with your organization's inference credential for as long as that process runs, including while Claude Desktop is closed. The same user account on the host, or a root user, can get it. Prefer a credential that expires, such as single sign-on or a credential helper that issues short-lived tokens, over a long-lived key. Where users sign in on the host with AWS or Google, the engine uses credentials kept there, also while Claude Desktop is closed, and the same accounts can get those. List only trusted hosts in `sshHostAllowlist`.